Priya maintains a small home-inspection app that sends roof photos and PDF reports to Claude through the Anthropic API. Her code converts each file into a long base64 string, a text encoding of the file's bytes, and places that string inside the message. She wonders whether the file content has to travel inside the message at all.

It does not. The Files API of the Anthropic API is an alternative way to handle file uploads. Instead of encoding images or PDFs directly in messages as base64 data, Priya uploads each file ahead of time and references it later. The upload is a separate API call that gives her a unique file ID, and her messages then carry that ID where the raw file data used to go.